Schema evolution in the Model Context Protocol (MCP) Events extension is meant to be additive. SEP-3415 (created 2026-10-05, for protocol revision `2026-07-28` and later) says servers SHOULD change an event type's `inputSchema` and `payloadSchema` only additively for as long as its `name` exists. New optional fields MAY appear. Existing fields SHOULD NOT be removed, renamed or retyped, and enums SHOULD NOT be narrowed. The reason is that a subscription can outlast the `events/list` response it was built from.